At most 2 queries beyond the required verify queries are allowed in a round after a complete written proof or refutation of the headline claim has arrived. Those extras serve the final document: writing up a corollary in full, proving a lemma that was only cited, or finding an independent second proof. A raise of the goal to a more significant statement lifts this limit; the proved chain is still sent for verification, and the remaining queries, up to the round's cap, go to the new OPEN [GOAL] line. The judge follows this rule in `/math-proof:siege`, part of Anthropic's math-proof plugin for Claude Code.